**`pickPrimarySkill` and `buildChain` in `zoom-general`**

`pickPrimarySkill` and `buildChain` are two functions in the sample routing code of the Zoom plugin's `zoom-general` skill. Both take the keyword flags that `detectSignals` returns for a query. The first checks them in a fixed order and falls back to `zoom-general`. The second starts a chain with the primary skill and appends `zoom-oauth` and `zoom-webhooks` when their signals are present and they aren't in the chain yet.

```ts
function pickPrimarySkill(s: ReturnType<typeof detectSignals>): SkillId {
  if (s.meetingCustomUi) return 'zoom-meeting-sdk-web-component-view';
  if (s.mcp) return 'zoom-mcp';
  if (s.restApi) return 'zoom-rest-api';
  if (s.customVideo) return 'zoom-video-sdk';
  return 'zoom-general';
}

function buildChain(primary: SkillId, s: ReturnType<typeof detectSignals>): SkillId[] {
  const chain = [primary];
  if (s.oauth && !chain.includes('zoom-oauth')) chain.push('zoom-oauth');
  if (s.webhooks && !chain.includes('zoom-webhooks')) chain.push('zoom-webhooks');
  return chain;
}
```